**My daughter has been playing piano for about two years, and I'd love fresh sight-reading material for her. Would the Sight Reading plugin for Claude cover her level, and what would I actually get back?**

Two years falls inside its range. The `piano-exercises` skill in the Sight Reading plugin writes new sight-reading exercises at a level you choose from 1 to 6, and that scale spans first lessons to about four years of playing. Once the exercises are written, the skill makes two things: a PDF that you can print and put on the music stand, and a page that plays the exercises aloud, so she can hear how they should sound.